Is there any request that makes Claude Opus 5.6 answer with thinking turned off? There is none, and the same holds for Claude Sonnet 5.6 and Claude Opus 5.5. A developer might try two routes through the Claude API. Leaving `thinking` out of the request still produces adaptive thinking, the mode otherwise requested with `thinking: {type: "adaptive"}`. Asking explicitly for no thinking fails with a 400 error, because these three models reject the `disabled` setting.